Viewpoints, summits, waterfalls, cafés and mountain huts are examples of what komoot's Claude marketplace listing calls highlights. A person planning a day outdoors who wants to know where such places are can have Claude look them up. Claude finds them through the komoot connector, which searches for highlights in addition to outdoor routes.